Ramp has a listing in the Claude marketplace, at claude.com/marketplace/plugins/ramp. The listing sums it up in one line: "Analyze spend and handle expenses, bills and approvals in Ramp". That line names two kinds of work, analysis of spend and the handling of three things, which are expenses, bills and approvals. The page carries a button labeled "Add to Claude", which is how Ramp is added.